A marketing agency dropped an integration some time ago, and now a staff member has asked for it back. The administrator who handles such requests by script tries to switch it on again and receives a refusal.

The refusal is the `connector_previously_removed` error of the beta Connectors API on the Claude Platform, returned with HTTP status 400. It means that the organization enabled this connector earlier and has since removed it. Its details object, `BetaConnectorPreviouslyRemovedErrorDetails`, carries:

```
error_code: "connector_previously_removed"
```

Only an owner in claude.ai can enable the connector again, so the script has no way to finish the job. The administrator should pass the matter to an owner. When that owner enables the connector in claude.ai, the action also approves the Connector Request that was waiting.